A settings panel is being designed for an interior design assistant, with controls for model, instructions, skills, tools and connected services. Which of them can stay active once a client's conversation has begun?

Among the agent-configuration fields of a Claude Managed Agents session, only `tools` and `mcp_servers` can change after creation, through `sessions.update()` on an `idle` session. The controls for `model`, `system` and `skills` belong on the screen shown before the conversation starts. To run with values other than the stored agent's, pass them at create time using the `agent_with_overrides` form, shown here in the Python SDK:

```python
session = client.beta.sessions.create(
    agent={
        "type": "agent_with_overrides",
        "id": agent.id,
        "model": "claude-opus-5-6",
    },
    environment_id=environment_id,
)
```

A `model` override replaces the agent's whole `model` object, so the agent's own `effort` is not carried over.